Every time Marcus tests his weather tools, the agent's reply comes back as one paragraph that mixes the answer with explanations and complaints. His grading script cannot tell which part to check.

The Claude Cookbook "Tool evaluation" notebook (September 10, 2025; Python, `claude-sonnet-4-6`) solves this with a system prompt named `EVALUATION_PROMPT`. It tells the agent to use the available tools to complete the task and to split its output into three tagged parts:

```
When given a task, you MUST:
1. Use the available tools to complete the task
2. Provide summary of each step in your approach, wrapped in <summary> tags
3. Provide feedback on the tools provided, wrapped in <feedback> tags
4. Provide your final response, wrapped in <response> tags
```

The prompt also says that the response should go last. Marcus passes it as `system=EVALUATION_PROMPT` and grades only the text inside `<response>`.